"Systems around us" is a description of AI agents that sets aside two other framings: the agent as a future colleague and the agent as a competitor. The phrase states how Rakuten views agents, and it came from Yusuke Kaji, General Manager of AI for Business at the company, during an interview with Anthropic about adopting Claude Managed Agents, the suite of APIs for building and deploying cloud-hosted agents at scale.